**Q: Can I just flip on Enterprise Frontier Safeguards in our Claude settings? One of our software vendors told us we need it.**

No, it isn't a self-serve toggle. Enterprise Frontier Safeguards (EFS), which is in beta, can be turned on only by companies that Anthropic has approved, so approval comes before any setup.

Your situation also changes which process you use. Because a software vendor asked you to apply, you should follow the separate process for applying from a vendor's link. The standard EFS application is for companies that are applying without such a request from a vendor.